**What does the MCP install confirmation screen actually protect against?**

*New to all this. When I click a link to add a local MCP server, what is that approval popup guarding me from?*

SEP-1024, a Final Model Context Protocol (MCP) proposal created 2025-07-22, requires clients with one-click local server setup to ask for consent before running any install command. It credits that dialog with addressing four threats: arbitrary code execution, social engineering, supply chain attacks, and privilege escalation. The same proposal is open about the limits. Even with these controls, users can approve something malicious, attackers can disguise commands, and clients can implement the dialog incorrectly. Later protocol changes aren't reflected in SEP-1024, so the current MCP specification holds the authoritative requirements.